In Claude Managed Agents, the async tools feature keeps a session open to new messages while a slow custom tool is still working. A custom tool is one that the client's own code executes. The client starts it in the background, sends the agent another request in the meantime, and returns the tool's result when it is ready. With a release agent, a deploy and the draft of its release note can both come from a single session, and the request for the draft doesn't wait for the deploy to end. Managed Agents is in beta, with the header `managed-agents-2026-04-01`.